**Q: An old script of ours builds prompts from `HUMAN_PROMPT` and `AI_PROMPT` and calls `completions.create`. I assumed a major SDK bump would keep that around for compatibility. Will it?**

It won't. Version 1.x of the `anthropic` Python SDK removed long-deprecated surface, and code that uses `completions.create`, `HUMAN_PROMPT` or `AI_PROMPT` breaks on it. Those calls have to be ported to the Messages API.

Search the project for all three names so that none is missed. The port also involves one real decision: which model the ported calls use. Surface that choice explicitly, for instance in the PR description, so the people who own the script can confirm it.